A startup founder types "water filter" into a patent search and is unhappy with what comes back. His habit from keyword engines is to keep queries short, and he wonders whether to trim further.

With the Patlytics connector, a plugin in the Claude marketplace, he should do the opposite. Patlytics search is semantic, not keyword-based, and the Patlytics listing says that a richer description returns better results for that reason. It names three things worth including: how the invention works, the problem it solves, and its components.

So the founder rewrites his request in plain prose. He explains how water moves through his filter, says that it addresses clogging in silty well water, and lists the housing, the mesh and the flushing valve. That fuller account is the sort of input the listing recommends.